# Why the same two blocks are discarded again and again

Thinking blocks 1 and 2 in a `claude-fable-5-2` conversation became invalid when code changed what came before them, and the first request afterward got a 400 error from the Claude API. On the following requests, those two blocks are thrown out every time, while block 3, then block 4 and later ones survive. You can confirm what was discarded by reading the `input_transformations` array, which names every dropped block. This pattern is what `thinking.block_binding.prefix_mismatch_behavior: "drop_block"` produces when sent on each request with the beta header `thinking-binding-controls-2026-08-01`.